Porting an extended output batch from Python to another language means renaming the field that caps response length. Extended output is the Message Batches API beta, enabled by the header `output-300k-2026-03-24`, that permits 300,000 output tokens on models such as Claude Opus 5.5 (Claude Opus 5.6 and Claude Sonnet 5.6 fail above 128,000). A Go or C# developer sets the cap through `MaxTokens`, with a capital M. A PHP or Java developer sets it through `maxTokens`, with a lowercase m.